Tomasz, an IT automation engineer at an Enterprise organization, has been asked to script a report on the AI sessions that employees run on their own computers. Before estimating the work he wants to know what he can retrieve and whether he must request a new credential.

Anthropic's Compliance API gives him three operations for Cowork and Claude Code sessions on users' machines:

- list sessions across the organization
- fetch one session's metadata
- pull a session's transcript

No new credential is needed, because all three work with the organization's existing Compliance Access Key. His script can therefore list the sessions first, look at the metadata of the ones that matter, and pull transcripts only for those. The capability, announced on August 11, 2026, is in beta for Enterprise organizations, and Anthropic says that audit coverage of these sessions has some exceptions.